Hannah counts four gateways that her media company has linked to Claude, so she expects room for the new video archive gateway. Instead she sees "This organization has reached its limit of 5 gateways. Remove one to connect another."

The fifth slot belongs to the authorization server a teammate connected. In Claude Tag's **Federated agent access**, an organization can register 5 addresses. An authorization server's audience address, which is its **Issuer URL** value or its token endpoint, is also registered as a gateway and counts toward the same 5. Hannah can find it in the **Gateways** table, marked "Used by a connected authorization server. Manage it from the Authorization servers section." Four gateways plus that address reach the limit, so she must remove a registered address before adding the archive gateway.